`model_context_window_exceeded` is a stop reason, a value that reports why a response ended. It was added as a new stop reason to the `ant` CLI, Anthropic's command-line tool, in version 1.20.0, released on 2026-07-23. The value is spelled in lowercase with underscores:

```
model_context_window_exceeded
```